**Where does the agent loop run, and what reins it in?**

*I always assumed the agent's control logic, its history, and its secrets all sit in the same container as the code it runs. How do I constrain it?*

That assumption doesn't hold for Claude Managed Agents (beta). By design, three things stay outside the sandbox: the agent loop, the session history, and vault secrets. The sandbox is where `bash` and the file tools run.

The agent loop runs on Anthropic's servers. You limit it with three things that you set: the tool set, the permission policies, and the budget. When setting a budget, note that the amount is in cents, so "500" means $5.